Java developers who want Claude to view and edit files through the Claude API can declare the text editor tool with a typed builder. The tool in question has the type `text_editor_20250728`, and statically typed SDKs besides Java name their class for it by the pattern that Java uses. In Java, the builder is found in `com.anthropic.models.messages` under the name `ToolTextEditor20250728`.